An IT coordinator at an accountancy firm is writing an internal guide. She wants the exact names of the tools that deal with clients, staff, accounts and workflow in the connector her colleagues use to query the firm's bookkeeping platform through Claude.

The Dext connector for Claude publishes its tool names on its marketplace listing. Its client, practice and account tools are these:

```
check_account_config
client_access
client_list
client_managers
client_users
colleague_time_spent
get_client_activity
get_client_stats
organisations
practice_users
list_checks
list_flows
list_insights
submit_feedback
```

She can copy them as written, including the British spelling of `organisations`. The connector has a further set of tools for tax and ledger data. For her guide, two statements from the listing apply throughout: every tool is read-only, and access follows each user's existing Dext permissions.